**Q: We take breaks during long meetings. I believe the Zoom Meeting SDK on Windows lets me put a local recording on hold and pick it up again. True?**

That's correct. The Windows Meeting SDK example in the partner-built Zoom plugin (anthropics/knowledge-work-plugins) uses two methods on `IMeetingRecordingController` for this, `PauseRecording()` and `ResumeRecording()`. Each returns an `SDKError`, which the example compares with `SDKERR_SUCCESS` before printing a confirmation. Both wrappers return early if the controller pointer, `g_recordController`, is null.

```cpp
void pauseRecording() {
    if (!g_recordController) return;

    SDKError err = g_recordController->PauseRecording();
    if (err == SDKERR_SUCCESS) {
        std::cout << "Recording paused" << std::endl;
    }
}

void resumeRecording() {
    if (!g_recordController) return;

    SDKError err = g_recordController->ResumeRecording();
    if (err == SDKERR_SUCCESS) {
        std::cout << "Recording resumed" << std::endl;
    }
}
```